A data migration tool has Claude Fable 5.1 write complete code files at `max` effort, where its developer measured better results. The wait is long, because at `xhigh` or `max` the model might draft the file in its thinking and write it again as the reply.

Appending a note to the end of the user message makes thinking much shorter on prose and code requests. It opens as follows, with `[max_tokens]` replaced by the request's real `max_tokens` value, for example 64,000:

```text
Everything produced in one reply, including any reasoning or drafting done before the reply, counts toward a single limit of about [max_tokens] tokens. If that limit is reached before the reply is finished, the person receives a cut-off response and has to start over. Composing an entire output or deliverable in full as reasoning and then again as a reply would double the length of the turn without improving the result, so don't do that.
```

The note then directs extra effort toward understanding the request, checking the inputs, and settling structure and other hard decisions.